A snowstorm kept most directors of an agricultural equipment maker away, but the two who arrived discussed and voted anyway. The chief executive asks the corporate secretary to write it up as usual.

The board-minutes skill in Anthropic's corporate-legal plugin has Claude confirm that quorum, the attendance required for a valid meeting, was present. If it was not, Claude is told to stop and flag the problem before drafting. The instruction reads: "Do not produce minutes that imply a valid meeting occurred."

Claude is instead to surface the question to outside counsel. The skill's reason is that the remediation path depends on the state of incorporation and the nature of the action. The paths it lists are ratification, re-meeting, written consent, or other.